# Migration note: replacing homemade desktop tools with the Claude API computer use toolset

A test-automation team had written its own click, type and screenshot tools for the Claude API. Each was a user-defined tool carrying three optional properties: `strict: true`, so that tool names and inputs followed the definitions; `input_examples`, holding sample input objects that showed Claude how to make a call; and `eager_input_streaming: true`, for fine-grained input streaming.

The team is moving to `computer_toolset_20260801`, a client toolset. One entry in `tools` declares a fixed group of member tools that Anthropic defines and the application executes. None of the three properties carries over.

- **`strict`** is unavailable on the computer use toolset, as it is on `browser_toolset_20260801`, `mcp_toolset` and the wait tool. An entry with `strict: true` is rejected with an `invalid_request_error`.
- **`input_examples`** is rejected the same way. It works on user-defined tools and on Anthropic-schema client tools other than the two toolsets and the wait tool, and never on server tools.
- **`eager_input_streaming`** is limited to user-defined tools. In a streamed response, each toolset member's `input` arrives as one complete `input_json_delta`.

The replacement entry is short:

```json
{
  "type": "computer_toolset_20260801",
  "allowed_callers": ["direct"],
  "cache_control": { "type": "ephemeral" }
}
```

Here `["direct"]` is the sole value that either toolset accepts for `allowed_callers`. The `cache_control` breakpoint sits on the entry, because member `configs` don't take it. The placement of `defer_loading` is the opposite: it is set member by member within `configs`, with the same value for every enabled member, and an entry whose members defer should carry no `cache_control`.

The team's remaining user-defined tools, such as its test-result reporter, keep all three properties.